**We have a single corporate proxy at a fixed address. If I put it in `egressProxyUrl` for Claude Desktop on 3P, which parts of the product actually use it? Will localhost traffic get sent there too?**

The managed key `egressProxyUrl` (Claude Desktop 1.44121.1 or later) takes an `http://` or `https://` proxy URL, such as `http://proxy.example.com:8080`. It has these effects:

- The app sends its own traffic through that proxy.
- The agent, meaning the Claude Code engine the app runs, receives the address as `HTTPS_PROXY` and `HTTP_PROXY` in every session on the device.
- On macOS and Windows, commands in the sandboxed shell, the isolated environment for the agent's task commands, receive the same variables.

Localhost traffic stays off the proxy: loopback and `.local` hosts still connect directly.